About 10^{2^98} digits is the size that Anthropic's math-olympiad skill gives for the term b_99 of the doubly-exponential recurrence b_{n+1}=2b_n²+b_n+1 from problem A6. Such a number should never be calculated exactly. Better routes are to reduce the arithmetic to ℤ/2^m, to follow only v_p(·), the valuation at a prime p, or to establish the recursion modulo whatever quantity matters. This advice is part of the computation bounds that the skill sets for its deep mode agent.